Searching the settings for an "enabled" flag, a developer of a museum ticketing system can't find how to make agents carry signed tokens that say who they are. The feature is agent identity on self-hosted Claude Managed Agents, and it has no on switch of its own. Any of its settings activates it, including minor ones such as `agent_identity.token_lifetime` or `agent_identity.jwks_uri`.

Once it is active, the server needs two things. One is `agent_identity.issuer`, an `https://` URL that agent tokens carry as their `iss` claim. The other is exactly one place for the signing key: `key_file`, `key_secret`, or `kms_key`, all under `agent_identity`.

The developer therefore sets the issuer to a URL such as `https://agents.example.com` and adds `agent_identity.key_file` in the same edit. Naming two key locations, or none, doesn't meet the requirement.